`allowManagedModsOnly`, an option of Claude Code's built-in guard set in managed settings, keeps user-installed mods from loading, which also stops their `$.http.fetch` requests. Mods are plugins that run code inside Claude Code.

```json
{
  "pluginConfigs": {
    "cc-plugin-sec-default@builtin": {
      "options": {
        "allowManagedModsOnly": true
      }
    }
  }
}
```

The alternative is a policy mod, one the organization installs to refuse what other mods do, that hooks `http.fetch` and refuses requests from users' mods. That hook needs a `.catch` handler that refuses as well, since Claude Code skips a failing hook and lets the request go ahead.